Suppose you run several Claude Code sessions and lose track of which is which, or you want to watch how full the context window is getting while you work. Perhaps you need to follow session costs, or you want the current git branch and status on screen the whole time. The Claude Code feature that fits all of these cases is the status line, a customizable bar at the bottom that displays the output of a shell script you configure.